**`costAnalytics.list` and its usage counterpart**

`costAnalytics.list` is the IAM permission that allows calls to the `/cost` endpoint of the beta Usage and Cost Analytics API on Claude Models on Google Cloud (Anthropic managed). The `/usage` endpoint, which reports token and request counts, has a permission of its own, `usageAnalytics.list`. Requests to either endpoint go through the organization-level base URL and carry Google Cloud credentials in place of an Admin API key.